Brewers at a craft brewery consult an assistant whose standing prompt contains the whole recipe handbook. During bottling they want very short replies, and the developer wants the handbook to stay cached.

Two Claude API features combine here. Prompt caching, a prefix match, is set by marking the stable system block with `cache_control`. The new instruction goes in a mid-conversation system message, a system-role entry placed after the newest user turn, which preserves the cached prefix. With the Anthropic Python SDK:

```python
response = client.messages.create(
    model=MODEL_ID,
    max_tokens=16000,
    system=[{"type": "text", "text": STABLE_SYSTEM, "cache_control": {"type": "ephemeral"}}],
    messages=history + [
        {"role": "user", "content": user_message},
        {"role": "system", "content": "Terse mode enabled - keep responses under 40 words."},
    ],
)
```

`STABLE_SYSTEM` is the unchanged handbook prompt, `history` the earlier turns and `user_message` the latest question. `MODEL_ID` must support mid-conversation system messages, and no beta header is required.